**Reading the results of a thinking-off latency test on a Claude model**

Thinking is the reasoning a Claude model produces as separate thinking tokens. After a test that reduces it, four observations are common enough to plan for.

*The request was rejected.* Support depends on two things together, the model and the effort level (the setting for how many tokens the model spends). Some Claude models accept a setting that turns thinking off, or only up-front thinking, at some effort levels, and other models reject it. These settings also may not combine with per-message effort, the form that changes effort between turns of a conversation. Confirm all three points for the model under test.

*Task time fell and the eval score fell too.* This is the expected shape of the trade. With thinking fully off, the thinking tokens disappear and the task usually finishes sooner, but the loss in quality can be large. The eval, a scored set of representative tasks, decides whether the exchange is acceptable.

*Visible replies grew longer.* Some Claude models, once thinking is disabled, write their reasoning into the reply itself. A test that records only seconds and thinking tokens misses this shift, so output tokens belong in the report as well.

*Only up-front thinking was turned off, and the first output arrived no sooner.* That setting acts on time to first visible output, a different target from total task time. It has something to remove only when replies would have opened with a long think. On traffic where they do not, it gains nothing, and quality may still suffer.